The Microsoft 365 admin center is where an organization turns on Claude for Microsoft 365 Copilot. Anthropic's September 24, 2025 announcement gave this as the way to get started: the organization's admin can enable access to Anthropic models there. At that launch, Claude was offered through Microsoft's Researcher agent and Copilot Studio.